**Q: I keep seeing `InputRequests` and `InputResponses` in MCP discussions. What are they, lists of messages?**

They are maps with string keys, not lists. MCP proposal SEP-2322, Multi Round-Trip Requests (created 2026-02-03), introduces both. `InputRequests` represents a set of one or more server-initiated requests to be sent to the client, and its values are those requests, for example elicitation or sampling requests. `InputResponses` represents the client's answers, and its values are the responses to those requests. Together they let a server ask for what it needs in the context of a client-initiated request such as a tool call. SEP-2322 has Final status and is preserved as a historical record, so the current MCP specification is authoritative where the protocol changed later.